**Claude's browser use tool sent a click with no `tab_id`. Bug? Which tab do I use?**

It isn't a bug. For member tools of the `browser_toolset_20260801` toolset, `tab_id` defaults to the active tab wherever it is optional. A call's `input` is exactly the parameters listed for that member. For `left_click`, those are `target`, plus the optional `modifiers` and `tab_id`.

This call omits `tab_id`, so your application clicks the element with reference `ref_3` in the active tab:

```json
{
  "type": "tool_use",
  "id": "toolu_01D7FLrfh4GYq7yT1ULFeyMV",
  "name": "left_click",
  "toolset_name": "browser",
  "input": { "target": { "type": "ref", "ref": "ref_3" } }
}
```

The same default applies to other members with an optional `tab_id`, including `navigate`, `screenshot`, and `zoom`.